Before writing any code, a developer at a wine importer lists the endpoints to mock for an exporter of conversations held in Claude's browser side panel. The list has one line so far.

It needs three. Claude in Chrome is a browser extension that lets users talk to Claude in a side panel, and the Compliance API (Claude Enterprise) returns its conversations according to how they ran:

* **Local session endpoints**, `product_surface` `claude_in_chrome`: conversations on the user's machine, in the classic side panel or from a scheduled shortcut (a saved prompt that runs on a schedule).
* **Remote session endpoints**, `product_surface` `cowork_remote`: side panel conversations that ran as Cowork sessions in the cloud.
* **Chat endpoints**: side panel chats in the unified Claude experience.

An organization can have more than one kind, so the exporter should read all three.